A support operations manager uses Claude Tag in her team's Slack threads. Her administrator was about to roll out an approved list of MCP servers containing only two internal URLs, and she feared Claude would lose the ability to read a conversation or answer in it.

That part keeps working. In Claude Code, `allowedMcpServers` is the allowlist a server normally has to match before it loads, but certain servers skip the check. A Claude Tag session's Slack tools are among them: the servers the session uses to read the thread and post its replies load without an allowlist entry. The administrator does not need to find a URL, command or name for them. This particular exemption covers those Slack tool servers, so another MCP server her team wants still needs a matching entry unless it belongs to a different exempt group.